`messages`, the conversation history of an async tool loop on the Claude Messages API, has to be saved if the conversation will be sent again later. The moment to save it is right after the cleanup code ends the running background calls, and this holds even if the loop failed. Anthropic's Python tutorial program discards the list on exit. The save would go here:

```python
try:
    run_loop()
finally:
    end_running_calls()
    # save messages here
```